**Customize > Connectors: disconnecting a personal Microsoft account**

Customize > Connectors is the place in Claude where a person disconnects a personal Microsoft account from the Microsoft 365 connector. A second step is available on Microsoft's side, where the person can remove the permission in their Microsoft account. Both apply to personal accounts such as Outlook.com, Hotmail, Live, or MSN, which can be connected on Free, Pro, Max, and Ultra plans.